A maximum expiration policy, where an organization has one, changes which expiration options the Claude Console offers for new API keys. Both preset durations and custom durations are limited to the maximum that the policy sets. The Never option, which otherwise creates a key with no end date, is unavailable in an organization that has such a policy.